Lena administers the Anthropic organization of a regional subsidiary, which sits under the parent organization run by head office. She queries whether the Compliance API is on and gets `enabled`, although nobody on her team remembers switching anything on.

The result is consistent with how the Claude API's Get Compliance Settings endpoint works. When an organization that has a parent organization calls `GET /v1/organizations/compliance_settings`, the `state` field, which reflects whether the Compliance API is enabled, shows the state inherited from the parent's configuration. There is one exception: the organization reads `enabled` if the Compliance API is on for that organization by itself.

For Lena, `enabled` can thus have two origins. Either head office's configuration has it enabled and her organization inherits that, or it is on for her subsidiary in its own right.